**Q: Disconnect vs. Remove for the Google Drive connector in Claude: same thing?**

They do different jobs. **Disconnect** signs Claude out of Google, and you sign back in later by connecting Google Drive again from the Connectors directory at claude.ai/customize/connectors. **Remove** takes the connector off your account. You'll find both by going to your connectors at claude.ai/customize/connectors/yours and selecting **Google Drive**. **Disconnect** appears either on that page or in its three-dot menu, and for **Remove** you open the three-dot menu. **Disconnect** is also the fix for a reconnection error that keeps coming back: disconnect first, then connect Google Drive again.